**Looking in the right part of the docs for the claude.ai prompt**

Someone hunting for the text that Claude Opus 5.5 uses on claude.ai and in the Claude apps might search the prompt engineering guides first, or try the system card on anthropic.com. The release notes area of the Claude Platform docs is where it is actually published. Opening https://platform.claude.com/docs/en/release-notes/system-prompts/claude-opus-5-5 brings up the Claude Opus 5.5 system prompt directly.